Deal descriptions in investment banking materials call for formal terms: "transformative transaction" in place of "big deal", "strategic fit" or "compelling strategic rationale" in place of "good fit", and "the company was acquired" in place of "they bought the company". That is the guidance of the IB Terminology Reference, a file that the ib-check-deck skill carries within the pitch-agent plugin of Anthropic's anthropics/financial-services repository.